The token issued through App Attest is short-lived and has a defined reach on the Claude API: Messages and token counting, within one workspace of your organization. App Attest is the authentication method for code in an iOS or macOS app, and it lets that app call Claude straight from the device. The developer has no key to create, copy or rotate.